A command such as `ls; rm notes.txt` begins with a harmless program and then chains a second one. Code that executes shell commands for Claude rejects input of that kind, because `;` is one of five shell operators to refuse, together with `&&`, `|`, `` ` `` and `$()`. The same code permits only executables that appear on an allowlist, since blocking known-dangerous commands is not enough. Both controls belong in any handler for `bash_20250124`, the Claude API's bash tool, whose commands are untrusted model output.